**We wait for the session to go idle before returning custom tool output on Bedrock Managed Agents, and sometimes we wait forever. What are we doing wrong?**

You are waiting on an event that may not arrive. The `stop_reason.event_ids` field of a `session.status_idle` event can list the tool call's id, but that event can come much later, or never. Take the id from the `agent.custom_tool_use` event itself.

Then send a `user.custom_tool_result` event through the beta Send Events endpoint on Amazon Bedrock (`POST /anthropic/v1/sessions/{session_id}/events`). Set `custom_tool_use_id` (1 to 128 characters) to that id. The `content` array is optional, and so is `is_error`, which says whether the tool execution resulted in an error.

```json
{
  "events": [
    {
      "type": "user.custom_tool_result",
      "custom_tool_use_id": "<id of the agent.custom_tool_use event>",
      "is_error": true
    }
  ]
}
```